**New to this API. After I delete an external key config, how can my script tell which key was removed and that it worked?**

A successful call to the Claude API's Delete External Key endpoint (`DELETE /v1/organizations/external_keys/{external_key_id}`) returns an object with two fields you can read for this. The `type` field is `"external_key_deleted"`, and the `external_key_id` field is a string holding the ID of the External Key that was deleted. Your script can check that `type` has that value and compare `external_key_id` with the ID it sent in the path. The object also carries an `id` field with the same value, but that one is deprecated in favor of `external_key_id`.